**Q: I set up Global instructions in Claude Cowork a while back. Those only affect Cowork, right?**

That stops being true once you have the new Claude experience. At that point, the Global instructions you used in Claude Cowork are part of Instructions for Claude, the account-wide setting that is applied to all of your conversations with Claude. Check that setting to make sure the instructions are what you want. Click your initials in the lower left corner, select "Settings," then "Your Claude," and read what appears under "Instructions." In the older Settings layout, select "Account" and look under "Instructions for Claude."